**Questions and Answers on Windsor.ai for CRM**

*What can a user ask once this Claude marketplace plugin is added?*
The plugin answers questions about data in a CRM (customer relationship management system): new leads, leads by source, pipeline by stage, won and lost deals, leads without follow-up, recent appointments and duplicate contacts.

*How many skills, commands and agents does it include?*
There is one agent, crm-analyst. The four slash commands are /duplicate-contacts, /new-leads, /pipeline-report and /weekly-crm-summary. The seven skills are crm-get-started, crm-insights, crm-manage, gohighlevel, hubspot, pipedrive and salesforce.

*Which skill handles setup?*
That is crm-get-started, which sets up the plugin and gets the user to a first answer. It includes signing in to the Windsor.ai CRM MCP server and connecting or reconnecting HubSpot, Salesforce, Pipedrive, GoHighLevel, Zoho CRM or ActiveCampaign.

*Which CRMs have a skill named after them?*
Four do. The pipedrive and salesforce skills analyze and update their CRMs through Windsor.ai. The hubspot skill analyzes HubSpot CRM and marketing data. The gohighlevel skill analyzes GoHighLevel contacts, opportunities, pipeline stages, deal value, appointments, campaigns and lead sources.

*What can it change in Salesforce?*
It can create, update and delete Salesforce records and convert leads. It can also update records in bulk or upsert them in bulk, meaning that existing records are updated and missing ones are created.

*Is there a ready-made pipeline report?*
The /pipeline-report command produces one, organized by stage, value and owner, from HubSpot, Salesforce, Pipedrive, GoHighLevel, Zoho or ActiveCampaign.